So that a local code review checks for what a particular team cares about, Claude Code follows what that team has written down about severity, about paths to skip, and about extra checks to make. As Anthropic described it on Nov 30, 2026, these instructions come from REVIEW.md, the review instructions file kept at the root of the repository on its default branch.